**`thread.fork()`**

`thread.fork()` duplicates an SDK message thread helper: its conversation, its fields and its request options. No request is made at that moment. On the fork's first turn, the helper sends the full conversation in a new create request, the kind that starts a thread, and from then on the two threads are independent. Message threads are a Claude API beta (`message-threads-2026-08-12`) that holds a conversation on the server for a short time.

```
Python, TypeScript, Java  thread.fork()
C#, Go                    thread.Fork()
PHP                       $thread->fork()
Ruby                      thread.fork
```